**Q: A colleague told me Redis is required to implement webhook subscriptions on an MCP server. True?**

It is not required. SEP-3415 (MCP Events extension, created 2026-10-05) uses Redis in its GitHub example, but that choice is illustrative and not normative. What you need depends on how the server is deployed. A single-process server can keep webhook subscriptions in memory with a TTL. A horizontally scaled server, with several replicas behind a load balancer, needs shared state, because the replica that receives an upstream event must be able to match it to subscriptions created on a different replica. Redis with key TTL is the obvious fit for that case, yet any shared store with expiry works.